**Performance changes in Claude Code 2.1.326**

Claude Code 2.1.326 included several speed and CPU improvements. On Windows, a session's first Bash command runs about a second faster. In Claude Desktop's new sessions, the first turn no longer waits up to 500 ms for local MCP servers whose tools load on demand. When more than 20 subagents are running, CPU use is lower because the token counts of background agents whose transcript isn't open update every 5 seconds.